Glob (file name search) and Grep (file content search) are Claude Code tools that macOS, Linux, and WSL sessions lack by default, since Claude normally searches with `find` and `grep` through Bash. Both tools return when `Bash` is removed from the session. Three things can remove it: a permissions deny rule, the `--disallowedTools` flag, or `--restricted`.